Mid-conversation tool changes come with a choice of two betas. `mid-conversation-tool-changes-2026-07-01` changes tools by reference. `inline-tools-2026-09-15` changes them by value or by reference, on the Claude API, Claude Platform on AWS, Claude Models on Google Cloud (Anthropic managed) and Microsoft Foundry. The feature is beta on the Claude API, Claude Platform on AWS, Amazon Bedrock, Vertex AI and Foundry, on the models that accept mid-conversation system messages. Per the docs, Bedrock's InvokeModel API does not carry it.